In Go, pulling work items from a self-hosted Claude Managed Agents queue follows an iterator pattern: advance with `poller.Next()`, read the item with `poller.Current()`, and check `poller.Err()` for a failure. An orchestrator running one container per session writes this loop and starts a container for each item. When the container owns the stop call, `AutoStop` is set with `param.NewOpt(false)`. The poller itself comes from this Go SDK constructor, with the option fields listed by name:

```go
environments.NewWorkPoller(ctx, client, environments.WorkPollerOptions{
	EnvironmentID, EnvironmentKey, BlockMs, ReclaimOlderThanMs, Drain,
	AutoStop: param.NewOpt(false),
})
```